Ten passes is the default ceiling in the sample Python SDK loop for Claude's computer use tool. A task ends sooner when Claude answers with no tool requests, which signals completion. If the requests keep coming, the loop stops at the ceiling anyway, since every pass calls `client.messages.create` and an endless cycle could bring unexpected API costs. The ceiling is set through an argument, raised to 20 in this call:

```python
sampling_loop("claude-opus-5-6", messages, max_iterations=20)
```

The parameter that provides this safeguard is `max_iterations`.